**Better with each version, but not solved**

Each new version of Claude has brought improvements in how often the assistant invents information, according to Anthropic. Made-up answers can still appear in Claude's responses, though. Anthropic is open that the difficulty continues and that it is shared by the whole field of AI. The name for this unsolved problem, in which a model presents fabricated content as fact, is hallucination.